Full-stack developer Noor wants Claude Code's shell commands fenced in, but her daily work has specific needs. She starts services with `docker compose`, writes build output to `/tmp/build`, updates `~/.kube`, and pulls from GitHub and npm. She also wants her PostgreSQL password file kept out of reach, and fewer approval prompts.

One `sandbox` block in `settings.json` covers all of it on macOS, Linux, or WSL2:

```json
{
  "sandbox": {
    "enabled": true,
    "autoAllowBashIfSandboxed": true,
    "excludedCommands": ["docker compose *"],
    "filesystem": {
      "allowWrite": ["/tmp/build", "~/.kube"],
      "denyRead": ["~/.pgpass"]
    },
    "network": {
      "allowedDomains": ["github.com", "*.npmjs.org"]
    }
  }
}
```

`enabled` turns on Bash sandboxing, and `autoAllowBashIfSandboxed` skips most permission prompts for sandboxed commands. `excludedCommands` runs `docker compose` outside the sandbox. `allowWrite` opens the two extra write paths, `denyRead` hides the password file, and `allowedDomains` pre-allows GitHub and npm.